The two IAM roles created by the Claude apps gateway AWS Terraform module (anthropics/claude-code, `examples/gateway/aws/terraform`) carry only least-privilege policies. The task role may invoke Bedrock on the Anthropic model ARNs. The execution role gets `secretsmanager:GetSecretValue` on exactly the three secrets the module creates, identified by ARN, together with the AWS-managed ECS execution policy. Inline policies are scoped to these two roles, so nothing else in the AWS account is touched.